A medical librarian is asked to assemble the evidence for estimating whether a study will succeed. Most of what she has saved is PDF articles and a Word copy of the protocol, and she wonders whether those formats will do.

The Clinical Trial Forecast skill, from Anthropic's anthropics/life-sciences repository, works from the user's own source files, and format matters. A run accepts PDF and Word files but cannot search them. Papers, protocols, analysis plans and regulatory reviews should be supplied as text, Markdown or HTML.

The skill also takes ClinicalTrials.gov records as API v2 JSON. The record of the trial being forecast is required. Alongside it go records of similar trials and of other drugs in the class. The librarian's job is therefore to collect those JSON records and to provide the documents in one of the three listed formats.